# Questions about files and locations when moving Claude Desktop on 3P data

These answers cover the export and import feature of Claude Desktop on third-party (3P), which moves a user's data to a new device.

**Can I pick the export zip from a network share on Windows?**
A network path such as `\\server\share` can lead to **Couldn’t read that file. Choose a different zip.** Choose the file from a mapped network drive such as `Z:\`, or copy it to a local folder on the new device. If the message appears in another situation, copy the file from the old device again, or make a new export.

**Why did my import bring sessions but no memory or project files?**
If you imported a folder instead of a zip file, that is the expected result. Folder imports carry neither memory nor project files.

**The wizard says that the export was made in another organization. Who fixes that?**
The full message is **That export was made in another organization. Choose an export made in this organization.** Ask your administrator to check that the old and new devices are in the same organization.

**My project's folder contains symbolic links. Do they travel?**
No. An export doesn't move symbolic links, so copy the files that they point to onto the new device yourself.

**Where are my Code sessions from an SSH host or Windows Subsystem for Linux (WSL)?**
They remain on the old device, and you can still open them there. The import can name them under **Folders with Code sessions on an SSH host or in WSL that weren’t imported**. For an SSH session, the conversation is also saved on the host.